A type list replaces OpenAPI's `nullable` in structured outputs schemas for Claude Opus 5.6 and Claude Sonnet 5.6, where `nullable` returns a 400 because it is not part of JSON Schema. Structured outputs are the Claude API features that hold responses and tool inputs to a schema. For a plain field, add `"null"` to the list of types, as shown below. Next to `enum`, `const` or `allOf`, use `anyOf` with `{"type": "null"}`.

```json
{"type": ["string", "null"]}
```